Getting up to speed on an unfamiliar codebase or project traditionally took weeks, and during 2025 that timeline started shrinking toward hours. The next step, expected in 2026, is for organizations to learn to make full use of this faster onboarding, which would alter how companies approach talent deployment and project resourcing. The 2025 observation and the 2026 expectation both come from Anthropic's 2026 Agentic Coding Trends Report.